Entering `name+test@example.com` won't admit a person whose Claude account uses `name@example.com` to a Linked billing app that isn't live, because Claude Platform treats those as two addresses. Capitalization is the only difference that gets ignored. There is also room for no more than 10 people. Both constraints apply to the app's **Test users** list in the Linked billing beta.